**Q: I've been a trademark paralegal for years, and I'm guessing we still order our usual searches after running `/ip-legal:clearance`. Is that how it's meant to work?**

A: That's right. The `clearance` skill, part of the ip-legal plugin in Anthropic's claude-for-legal repository, states that it does not substitute for any of these:

- TESS search
- state-registry search
- common-law search
- international search
- watch-service check
- design-mark search

The skill is a first-pass trademark triage. It checks for similar marks against whatever research tools are connected, and if nothing is connected it says so in the output and proceeds with the factor analysis only. Its recommended next steps always include a full clearance opinion from registered trademark counsel.